**Q: I'm new on a marketing team and our homepage calls the product "Revolutionary." Where would a word like that land in the claude-for-legal marketing review?**

"Revolutionary" is one of the listed examples of a vague or subjective claim in the marketing-claims-review skill, part of the product-legal plugin in Anthropic's claude-for-legal repository. The category covers subjective assertions with no measurable content. The skill's two other examples are "The best way to manage your projects" and "You'll love it".

Landing in this category is not an automatic pass. The skill says that whether such a claim is actionable depends on jurisdiction, context and audience, and it calls for research on those points before concluding.